At a quarterly review, the marketing lead of a company that sells accounting software is asked a question he cannot answer: when a small-business owner asks an AI assistant which bookkeeping tool to choose, does the company's name come up at all? He also suspects the pricing page is poorly suited to search.

The Hermoso SEO & AI Search plugin, listed in the Claude marketplace, addresses both points. According to its listing, it lets a user see whether AI assistants name, cite or recommend a brand for the questions that the brand's buyers ask. Those are three separate outcomes to look at: named, cited and recommended. The listing also says the plugin can audit any page for search and AI answers, so the marketing lead could point it at the pricing page and have it examined for both audiences from Claude.